**Briefing: SignNow for Claude and its embedded workflow tools**

**What it is.** SignNow appears among the plugins on the Claude marketplace, where its stated purpose is automating eSignature workflows from within Claude. Its MCP server is the piece that gives Claude a direct connection to the user's SignNow account, so that the entire signing workflow can be run by conversation.

**What it is presented for.** Contracts, agreements and approvals are the cases that the listing names.

**What is claimed, and by whom.** The marketplace listing for SignNow says that documents get signed faster and that the user does not need to switch between tools. It also says that Claude takes on the SignNow actions "so you can focus on your work instead of chasing signatures."

**The embedded tools.** Six of the server's tools carry the word "embedded" in their names. They form three pairs, each made of a base tool and a template variant:

- Invite: `create_embedded_invite` and `create_embedded_invite_from_template`
- Sending: `create_embedded_sending` and `create_embedded_sending_from_template`
- Editor: `create_embedded_editor` and `create_embedded_editor_from_template`

Each variant is the base name with `_from_template` added at the end, so knowing the three base names is enough to reconstruct all six.